**Q: My computer use request started failing right after I added `strict: true` to the toolset entry. Did I break the syntax?**

The syntax is probably fine; that entry simply doesn't take the flag. On the Claude API, strict tool use is unavailable for the computer use toolset entry, `computer_toolset_20260801`, and a request that sets `strict: true` on it is rejected. The browser use toolset entry, `browser_toolset_20260801`, behaves the same way.

Remove `strict` from the toolset entry and send the request again. Strict mode remains the right choice for tools that you define with your own `input_schema`: there, `"strict": true` sits beside `name` and `description`, and the tool's `input` follows your schema when the stop reason is `tool_use`.